**Q: We just finished building an eval for our Claude API app. Does that change when we should experiment with models?**

Yes, it is the one exception to the usual order. Model choice limits the intelligence ceiling of the application, so cost optimization normally leaves it until after every lever that does not, such as prompt caching and batch processing.

A project with an eval that runs a hillclimb loop (one change at a time, measured, then kept or reverted) can explore model and effort combinations early. The eval can detect the case where a stronger model at lower effort is the cheaper option.

Teams without an eval cannot see that case. For them a model swap remains the riskiest change, and it should stay last.